"Remove access" is the option that takes a member out of a private Claude project on a Team or Enterprise plan. A project member with "Can edit" permissions opens the project's "Share" menu, clicks the role shown to the right of the member's name, and selects "Remove access." After removal, that person can no longer access the project or its content.